An astronomy club's observing-log assistant holds one chat per member all year, and its developer must decide what Claude sees once the older part has been condensed. Threshold compaction on the Claude Messages API (beta, header `compact-2026-01-12`) summarizes older context when input tokens reach a trigger and returns the summary in a `compaction` block. It offers two ways to carry on.

In the first, the conversation continues from the summary alone: append each full response to the history and keep chatting. In the second, recent turns survive word for word: set `pause_after_compaction` on the `compact_20260112` edit, then reinsert those turns after the `compaction` block. The second way suits a member who has just typed exact telescope coordinates and asks about them in the next message. It needs a follow-up request to get the reply, and Anthropic's example also strips thinking blocks from the reinserted assistant turn.